**Hi all! Someone uploaded a screenshot and a plain text file, and my Inference hooks server saw `not_applicable` under labels for both. Did the label scan break?**

Nothing broke. In an Inference hooks file frame, `sensitivity_labels.type` set to `not_applicable` means Anthropic doesn't read Microsoft Purview labels from that kind of file. Images and text files are two examples. The object carries neither `labels` nor `reason`:

```json
{
  "type": "not_applicable"
}
```

A problem with the read would show up differently: `unreadable` when something in the file prevented it, or `not_checked` when Anthropic didn't read the labels or didn't finish. Your AI security server still has to return an allow or deny verdict for these uploads. File checks, which produce file frames, are in beta and part of Inference hooks for Claude Enterprise organizations.